Protocol session state depth is a reachability axis in the Default Attack Surface Reduction stage of Anthropic's Claude Security plugin. It runs from code reachable at the first message, to code reachable only after negotiation, to code reachable only in a deep, established session. The stage treats it as the weakest of its four axes because state machines can often be driven cheaply, and it prefers the other axes when they are available. The axis remains useful for ordering checks inside a pre-auth attack surface.